Matching GUIDs is how an AI security server denies a labeled upload in Claude Enterprise Inference hooks, whose file checks are in beta. If any `label_id` in the file frame's `labels` list equals the GUID of a blocked Microsoft Purview label, the verdict is deny. The reverse inference isn't safe: the list holds at most 16 entries and may be incomplete or empty, so the file might carry a blocked label that isn't shown. With nothing in the list, apply the unlabeled-file policy. All of this concerns frames whose `sensitivity_labels.type` is `found`.